Trust matters when you let MCP tools run unchecked, because the toolset-wide policy in Claude Managed Agents (beta) also applies to tools that the server introduces after you configure it. For that setup, use `always_allow` only when the MCP server is one you trust. The policy goes in `default_config.permission_policy` on the `mcp_toolset` entry, shown here in Python:

```python
{
    "type": "mcp_toolset",
    "mcp_server_name": "github",
    "default_config": {
        "permission_policy": {"type": "always_allow"},
    },
}
```